**Q: I've finished the first three parts of Anthropic's "Ship Your First Managed Agent" workshop. How do I get the agent to give me a postmortem file I can actually download?**

That is Part 4, file output, which takes about 10 minutes. In the `ship-your-first-managed-agent` folder of the anthropics/cwc-workshops repository, give Claude Code this prompt:

```
let it write a postmortem PDF
```

Claude Code attaches a second skill to the agent, named `postmortem-report`, and implements the download. A skill is a folder of instructions that the agent loads on demand. Once that is done, go to the agent chat in the workshop's on-call dashboard and ask:

> Write the postmortem PDF.

A download button then appears under the chat.